Skill scanning in Claude Desktop v18.35363.2 (2026-12-04), for third-party deployments, was changed to accept just under 1 MB of text, in one file or several. That size applied when the model list had Claude Opus 5.5 or Claude Sonnet 5.5, unless the model's entry set `supports1m` to `false`. A model listed under another name needed `behavesAs`.